**Making an agent work through a queue from one message**

An agent that should drain a queue in strict order needs to know the sequence, the pacing and the stopping condition. One user message can carry all three: numbered steps tied to tools (`get_next_ticket()`, `classify_ticket()`, `search_knowledge_base()`, `set_priority()`, `route_to_team()`, `draft_response()`, `mark_complete()`, then a step to continue), an instruction to handle one ticket at a time and finish all 7 steps first, and an order to keep fetching until an error reports an empty queue. The Claude Cookbook's November 24, 2025 compaction tutorial prompts `claude-sonnet-4-6` this way with the Anthropic Python SDK's beta tool runner.